A maintainer of an open-source library has a helper agent that fixes formatting, and he is tired of approving each of its file edits. He wants a different approval behavior for that helper specifically.

The TypeScript Agent SDK has an optional `permissionMode` field on `AgentDefinition`, the type that configures a subagent in code. It sets the permission mode for tool execution within that agent and takes a `PermissionMode` value: `"default"`, `"acceptEdits"`, `"bypassPermissions"`, `"plan"`, `"dontAsk"` or `"auto"`. The mode that auto-accepts file edits is `"acceptEdits"`.

```typescript
const formatter: AgentDefinition = {
  description: "Use to fix formatting in source files",
  prompt: "You fix formatting without changing behavior.",
  permissionMode: "acceptEdits"
};
```

Setting the field does not guarantee that the mode takes effect on every run. The subagent inheritance rules decide when an agent's `permissionMode` applies.